A deputy CIO at a federal agency has heard staff ask for the same coding and desktop assistant tools that their private-sector friends use. She wants to know whether a version for government exists and what environment it runs in.

On July 7, 2026, Anthropic announced that Claude Code and Claude Cowork were available in public beta in Claude for Government Desktop. Two details answer her question directly. First, Claude for Government Desktop is built on the same application that Anthropic's commercial customers use. Second, it is delivered through a FedRAMP High authorized environment. Claude Code is the part aimed at building and modernizing software, and Claude Cowork works with files on the desktop. In her briefing she should describe the offering as a public beta, which was its status on the announcement date.